**My understanding is that AWS Agents for DevSecOps only does static scans and hands you a report, so it never touches a running system or changes code. Correct?**

No, it does more than that. Scanning source code for vulnerabilities is one of its abilities, but the AWS Agents for DevSecOps plugin for Claude Code can also run penetration tests against live endpoints, and it can apply auto-generated fixes. All three are requested through conversational prompts from your editor. A prompt such as "Scan this directory for security vulnerabilities" asks for a code scan, while "Run a pentest against my staging endpoint" asks for a test against a running endpoint.